# Design note: what enters a conversation when Claude searches other sessions in Claude Desktop on 3P

**Data path.** Claude Desktop on third-party (3P) lets Claude read the user's other chats and tasks on the device with no approval prompt. The material becomes part of the current conversation, and that conversation is sent to your inference provider. Claude gets there through a search or a list of tasks, and Code sessions are out of reach for both. The search requires Claude Desktop 19.56994.0 or later; earlier versions offer only the list of tasks.

**Content that the search returns**

| Item | Does Claude get it? |
| - | - |
| What the user and Claude wrote | Yes |
| Names of attached files | Yes |
| Text that the user added to a message, such as pasted text | Yes |
| Names of the tools Claude used, with the paths of their files | Yes |
| Tools' input, such as commands and the text of files Claude wrote | Yes, in Claude Desktop 20.24353.0 or later |
| Tools' results | No |

The app masks some passwords and keys in tool input, but not all of them.

**Default state.** The user's **Search and reference chats** toggle starts on. The exception is a HIPAA-ready organization on the Enterprise Admin Console, where it starts off. That initial off state blocks only the search: a task can still list and read the user's other tasks, and a chat can still open other sessions' artifacts. To stop both, an administrator puts `mcp__session_info__list_sessions` and `mcp__session_info__read_transcript` in `disabledBuiltinTools`.